A manufacturer runs its own GitHub Enterprise Server, and a developer there has published a catalog of Claude Code plugins on it. Colleagues in the main office add it easily, but a contractor working on her own laptop cannot.

For a marketplace hosted on GitHub Enterprise Server, every Claude Code user needs git access to that host from their own machine. Claude Code runs `git` locally with prompts turned off and has no token of its own, so the contractor's laptop must be able to reach the server and must already hold working credentials for it. The developer should also send the full repository URL for `/plugin marketplace add`, because the `owner/repo` shorthand always means github.com, never the company's server.